**I was hunting for fields inside `sources.enabled.default` and `settings.reply_mode.thread` on the Claude Tag Slack channel data source and found nothing. Am I missing something?**

No, the documented schema for `anthropic_beta_claude_tag_slack_channel` in the Anthropic Terraform provider lists no nested fields there. Under `sources.enabled` and `sources.environment_id`, which name the settings level each value comes from, the `default` and `slack_default` levels have no fields listed, while levels such as `slack_channel` carry an identifier. The same is true of `settings.reply_mode`, which describes how Claude takes part in the channel. Its four options are `always_awake`, `automatic`, `mention_only` and `thread`, and the schema shows each as a read-only Attributes object with nothing listed inside it.